Four of the 20 tools in a Claude plugin for PDF work have the word "editor" in their names. Two of them begin with "open": `open_pdf_document_editor` and `open_in_web_editor`. The other two are `describe_editor_pages` and `apply_editor_command`. All four come with PDF.net, the plugin that connects pdf.net to Claude and is listed in the Claude marketplace as able to edit PDFs in place.